Editing an earlier message partway through a chat with Claude puts the saved thinking out of step with the conversation. Swapping the system prompt has the same effect, as does changing the tools, meaning the functions available to Claude. On Claude Opus 5.6 and some other models, the Claude API can respond to that mismatch with a 400 error instead of a reply.